The ~2 MB cutoff decides whether an attachment is embedded in `report.html`, the report of a `/claude-api hillclimb` eval for a Claude-powered app. With the full viewer, a file under roughly 2 MB is inlined into the HTML. A larger file is not embedded and remains a download link. The limit exists so that the report does not balloon, and the figure is approximate rather than an exact byte count.